`cma-dispatcher` (anthropics/anthropic-cli) records a CMA work item keyed by a pod's UID, and it waits before doing so. On the claim path the claim's Sandbox must be Ready, and on either path the Sandbox's pod must be Running. Four conditions decide which pod qualifies: it is named by the Sandbox's `agents.x-k8s.io/pod-name` annotation or after the Sandbox, it is controlled by the Sandbox, it was created no earlier than the Sandbox's last resume, and it is not terminating.